# Troubleshooting: Claude Code refuses to write a settings file

**Symptom.** Claude tries to write a file in Claude Code (CLI, Desktop app or cloud session), and the tool call fails:

```text
<path>: Writes to Claude Code settings files are blocked while permissions.blockWritesOutsideWorkingDirectories is on, because a settings file can lift that block. While a managed settings folder cannot be resolved, any .json file counts as one.
```

**Cause.** Two conditions hold together. The setting `permissions.blockWritesOutsideWorkingDirectories`, which stops writes outside the session's working directories, is on, and Claude Code regards the target as one of its settings files. A settings file could remove the restriction, so Claude may not write one.

**Fix for a settings file you recognize.** Open the file and make the change yourself. If you want Claude to edit settings files again, delete `permissions.blockWritesOutsideWorkingDirectories` from every settings file that sets it, and then restart Claude Code.

**Fix for a file you don't think of as settings.** Claude Code puts three more kinds of file in the same category:

| The file | Who acts | What they do |
| :- | :- | :- |
| A file you passed to `--agents` or `--mcp-config` | You | Edit it by hand |
| The stored copy of server-managed settings, or a file kept with it | An Owner | Change the setting in server-managed settings |
| Any `.json` file, while Claude Code can't work out where the `managed-settings.d/` folder leads | Your administrator | Check that folder |

The last row explains the most surprising case. An ordinary JSON file in your project can be refused as a settings file for as long as the managed settings folder stays unresolved and the setting stays on.